`rmcp` is the crate that provides the Rust SDK for the Model Context Protocol (MCP). Its code lives in the GitHub repository modelcontextprotocol/rust-sdk. Along with the SDK itself, the crate supplies the child-process stdio transport, which an MCP client uses to connect to a server running as a child process over standard input and output. The Rust client tutorial in docs version 2026-07-28 imports that transport as follows:

```rust
use rmcp::transport::TokioChildProcess;
```